**Q: Typing • or - at the start of each line in a `text` string gives me a bulleted list in the `k12-lesson-differentiation` Word output, right?**

A: No, it gives you one run-on line. On the skill's Word path, a paragraph collapses line breaks, so bullets written inside a `text` string run together into a single line. For that reason the skill says never to write bullet characters (•, -) inside a `text` string in `differentiation.json`, the file the Word documents are rendered from. A `list` block is used instead:

```json
{"type": "list", "items": ["Read the task", "Show your work"]}
```

The block also accepts an optional `label` and an optional `ordered` field.